**Is there a Claude skill that estimates a trial's odds of success, and does it show how it got the figure?**

There is one, called Clinical Trial Forecast, listed in the Life Sciences Marketplace at anthropics/life-sciences under the plugin ID `clinical-trial-forecast@life-sciences`. It estimates the probability that a registered clinical trial meets its goal. The estimate does not come alone: the skill provides a cited report along with the simulation model behind the number. Note where it operates, because the marketplace's README says this skill runs in Claude Science. More detail is in the skill's own README, at `clinical-trial-forecast/README.md` in the repository.